A nonprofit's grant-finding tool sends a Claude agent through many searches and documents before it writes a report. One report costs enough that the director rations them, and the developer wants evidence of what could change for research-style work.

Prompt caching, which bills repeated input at a discounted cache-read rate, has been measured on this kind of task. Anthropic priced its DeepResearch Bench II runs with and without the cache discount:

| Model | Without caching | With caching |
| --- | --- | --- |
| Claude Fable 5.1 | $40.58 USD a task | $5.64 USD a task |
| Claude Sonnet 5.5 | $5.13 USD a task | $1.05 USD a task |

Those runs read 89% to 93% of their input tokens from the cache. The figures are Anthropic-internal and directional, not guarantees, so the developer should turn caching on and then check both the cost per report and the cached share of input.